After a member moves a tagged session into a project, spend in that project can show up without the session's earlier tag value. It happens when the destination project had no value for that tag, and it applies to chats in the same way. A report from the beta Usage and Cost Analytics API on Claude Platform (header `analytics-usage-cost-2026-08-24`) lists this usage in the rows where the chat and session tag field, `tags.claude_apps`, is `null`.